**Our helper script passed Claude Code's checks. So everything it executes has been vetted too, right?**

No, the checks stop short of that. For an organization managing Claude Code in the terminal from the Enterprise Admin Console, Claude Code checks the **Helper script** and the **OTLP headers helper script** before running them. On macOS and Linux the check covers the script, its `#!` interpreter, files named by arguments and the folders above them; on Windows it covers only the location of the script and of files named by arguments.

Two things go unchecked: the programs that your script starts, and code that its interpreter loads from the developer's folders. A pass therefore tells you nothing about either one.